To offer Linked billing, a developer brings two things. The first is an OAuth app, which registers the product with Anthropic. The second is an identity provider that issues tokens to the product's back end. Linked billing is a feature of Claude Platform OAuth (beta) that lets customers pay for the product's Claude usage through their own Claude organization, and those customers, for their part, need an organization that pays Anthropic directly.